To stop Excel or Sheets from reading a quote as a formula, a single apostrophe (`'`) goes in front of any cell value that starts with `=`, `+`, `-`, `@`, a tab (`\t`) or a carriage return (`\r`). The prefix is used in all three spreadsheet-bound formats, CSV, XLSX and Sheets, and a log of the altered cells lets a reviewer see which quotes were changed. Claude follows this check when writing charts under the `/claim-chart` skill in Anthropic's claude-for-legal repository.